# Decision guide: when the Token counting endpoint can pre-check an image

The Claude API's Token counting endpoint estimates token cost without running inference. Its value as a preflight check for an image depends on the question you are asking and on how the image is supplied. Below, a *marked* image is an image block that opts out of automatic resizing:

```json
{
  "type": "image",
  "source": { "type": "base64", "media_type": "image/png", "data": "..." },
  "transformations": { "oversized_image": "error" }
}
```

| Question | Can counting answer it? |
|---|---|
| Would this marked, embedded image need resizing? | Yes |
| Would this marked URL or file ID image need resizing? | No |
| Is this image within the Messages API request limits? | No |

**Embedded and marked: count first.** The endpoint respects `transformations` and refuses the image just as the Messages API would. On Messages, that refusal is a 400 `invalid_request_error` stating the image's dimensions and the largest dimensions that fit. Rescale to that target, which is the largest size at the same aspect ratio accepted by every model the request names, then resend.

**URL or file ID: handle it at Messages time.** Counting doesn't fetch these images; it rejects them. The oversize check happens only on the Messages call, once the bytes have been fetched. The resulting error lacks the leading position, so with several such images you can't tell from the message which one caused it. When you need either an advance check or a named position such as `messages.0.content.0`, embed the image as base64.

**Request limits: keep your error handling.** Counting derives its estimate from the image's dimensions and doesn't fully process the file. An image that counts without complaint may still be refused when you send it to the Messages API.